Fetching one particular prompt from a Model Context Protocol (MCP) server takes two inputs: the name of the prompt and the values for its arguments. A Python client hands both to its session, awaits the reply, and gives back `result.messages` to the caller. The client method that performs this retrieval is called `get_prompt`, with parameters `prompt_name` and `args`.

```python
async def get_prompt(self, prompt_name, args: dict[str, str]):
    result = await self.session().get_prompt(prompt_name, args)
    return result.messages
```